A client that invokes a tool over Model Context Protocol (MCP) version 2026-07-28 cannot assume a successful reply always contains a `CallToolResult`. The `result` of a non-error answer to `tools/call` may instead be an `InputRequiredResult`. In both cases the JSON-RPC envelope around it is the same: `jsonrpc: "2.0"`, an `id` and the `result` itself. The type that describes this envelope is `CallToolResultResponse`.